To trace what an organization's own administrators and applications did on Claude Platform, look at the standard event types in the Compliance API Activity Feed. Those types cover the organization's API calls, admin actions and Compliance API reads. The `anthropic_access` activities in the same feed are the wrong place to search, since they describe views by Anthropic employees. They come from Access Transparency, which does not record the customer's own activity.